**Field guide: identifying an unlabeled secret in a self-hosted agent deployment**

Someone cleaning up a secrets manager may find values whose labels have drifted. On Claude Managed Agents with a self-hosted environment (`config.type: "self_hosted"`, where tools run in your container and the agent loop runs at Anthropic), the shape of a value says what it does.

**It starts with `sk-ant-oat01-`.** That format matches the environment key, `ANTHROPIC_ENVIRONMENT_KEY`. Someone made it in the Console with "Generate environment key", and it opens the work queue of a single environment. A secrets manager is the right home for it. If it has been exposed anywhere, rotate it yourself, because Anthropic cannot revoke a leaked environment key quickly. Console-generated environment keys do not work on Claude Platform on AWS or on Claude Models on Google Cloud (Anthropic managed), where workers authenticate with that cloud's credentials.

**It starts with `whsec_`.** You have the webhook signing key, needed only when webhooks wake your workers. Expose it as `ANTHROPIC_WEBHOOK_SIGNING_KEY`, and `client.beta.webhooks.unwrap()` takes it from the environment to verify signatures, with no key argument.

**It is labeled `ANTHROPIC_WORK_SECRET`.** This third credential is identified by its origin: Anthropic issues one per session, as the `secret` on the work item that a worker claims. It posts that session's events and reads and writes the memory stores attached to the session. When each session gets its own sandbox, your launcher must hand it over, either by forwarding the variable or by passing `work_secret=` (Python), `workSecret` (TypeScript) or `WorkSecret` (Go). Its only proper destination is the sandbox serving that one session. A copy found in an image, a shared volume or a log points to a launcher that needs fixing.